# Worked example: finding the credential for an MCP server on Google Cloud (Anthropic managed)

A developer working on Google Cloud (Anthropic managed) wants to know which credential in a vault refers to the MCP server `https://example-server.modelcontextprotocol.io/sse`. The beta List Credentials endpoint supplies the vault's contents.

The URL names the Google Cloud project, the `global` location and the workspace, and then continues after `invoke` with the vault path. Authentication uses an access token printed by gcloud:

```bash
curl https://claude.googleapis.com/v1/projects/$ANTHROPIC_GOOGLE_CLOUD_PROJECT/locations/global/workspaces/$ANTHROPIC_GOOGLE_CLOUD_WORKSPACE_ID/invoke/v1/vaults/$VAULT_ID/credentials \
    -H 'anthropic-version: 2026-10-21' \
    -H 'anthropic-beta: managed-agents-2026-04-01' \
    -H "Authorization: Bearer $(gcloud auth application-default print-access-token)"
```

No `page` query parameter is present, so this call fetches the first page. Its `data` field is an array of `BetaManagedAgentsCredential` objects sorted newest first, which puts the vault's most recent credentials at the top.

The developer looks at the `auth` object of each entry. In Anthropic's example response, that object has a `type` of `"static_bearer"` and holds the server address in `mcp_server_url`:

```json
"auth": {
  "mcp_server_url": "https://example-server.modelcontextprotocol.io/sse",
  "type": "static_bearer"
}
```

If no entry on the page matches, the second response field decides the next move. That field is `next_page`, a pagination token. When it holds a string such as `page_MjAyNS0wNS0xNFQwMDowMDowMFo=`, the developer repeats the request with that value in the optional `page` query parameter and searches the new `data` array. When it is null, the results are exhausted.